How does an invoicing app confirm, long after the original login with a Claude account, that the user still has access? It obtains a new ID token, the signed token that carries the details the user approved. Getting new ID tokens after the initial sign-in depends on something the app asks for in signing in with Claude, the beta login feature on Claude Platform. That request is for offline access.